A Ruby service that streams Claude responses may notice that a value it set for one backup model has no effect on the retry. Moving the value onto the request itself solves this, as does sending that request without streaming. The behavior comes from client-side fallback, the beta Claude Platform middleware that retries refusals: during a stream, the Ruby, TypeScript, C# and Java SDKs read only `model` and `speed` from a fallback entry.